**We already have a UI component that renders Messages API calls. Can it display Safety Case Transcripts for our reviewers?**

It's a reasonable starting point. A Transcript in Enterprise Frontier Safeguards (beta) is a JSON object for one message, and its `request` (your prompt) and `response` (Claude's reply) follow the Messages API's format. Find each one through `transcripts[].object_key` in the Safety Case file.

Adjust the component for the ways a Transcript differs from the original call:

- `response` can be `null`.
- Thinking blocks are removed.
- MCP server tokens are redacted.
- An image or a document can appear as a placeholder.

Handle a missing Transcript as well: `object_key` is `null` if Anthropic kept no copy, and the object can be absent from the bucket.